Ten minutes after submitting an update to a shift-scheduling plugin, a hotel group's developer still sees no verdict. His habit with stuck jobs is to resubmit and hope that the second attempt moves faster.

With the Plugins API on Claude Platform, that is the wrong response. When a version's content scan is still `processing`, he should not upload the same files again. He should read the scan of the existing version again later.

How long to wait is his own decision: he picks a time limit, such as 15 minutes, and sees where the scan stands when it runs out. One missed limit only means checking again afterward. If the scan has remained `processing` after he has reached that limit several times, the next move is to contact support. If a later read shows another result, he acts on that result.